**Claude's voice mode on the Free plan and on paid plans**

Anthropic's beta update of July 23, 2026 expanded voice mode, the spoken way of using Claude, in three areas: models, tools and languages. The Free plan and paid plans differ in two of those areas and match in the third.

| | Free plan | Paid plans |
|---|---|---|
| Models | Claude Haiku | Claude Haiku, Claude Sonnet and Claude Opus |
| Connected tools | One | All that the user has connected |
| Languages | Every available language | Every available language |

**Models differ.** Voice mode has a model picker, the control for choosing which Claude model answers, and it can be used in the middle of a conversation. Because Claude Opus and Claude Sonnet come only with paid plans, moving among the three models is something paid users can do. Free users talk to Claude Haiku.

**Tools differ.** A connected tool is a service, such as Gmail or Slack, that the user has linked to Claude. Voice mode can reach these tools. On the Free plan the limit is one connected tool, and a paid plan lifts it to all of the user's connected tools.

**Languages match.** The update added many more languages, among them Spanish, Portuguese, French, Italian, German, Hindi, Indonesian, Japanese and Korean. None of them is held back for paying users, since the Free plan includes every language that voice mode offers.